The Comprehensive Network Diagnostic Pattern, an example in the Zoom plugin's probe-sdk skill in Anthropic's knowledge-work-plugins repository, carries a note about the final diagnostic report of the Zoom Probe SDK. That report is the value obtained by awaiting `prober.startToDiagnose`. The note recommends wrapping the report's fields behind an adapter layer, and the reason it gives is version drift.